Cells in a correlation matrix built by Claude are clickable. In the Claude app on web or desktop at claude.ai, clicking any cell of the grid that Claude makes from an uploaded CSV opens a scatter plot for that pair of variables. The scatter appears below the matrix. The grid itself stays in place while the detail expands beneath it, so the overview of all pairs remains.